The `ssl` parameter is the wrong way to configure TLS in a database connection string for self-hosted Claude Managed Agents. Use the `sslmode` parameter instead. This is one of several connection string rules that the server needs in order to start after an upgrade, and it applies whichever release you upgrade from. Look for `ssl` in every connection string in your database settings, not only the main one.